The `match` block of an Anthropic Workload Identity Federation rule should be locked to the narrowest scope that fits the use case. For SPIFFE, a `subject_prefix` of `spiffe://prod.example.com/*` admits every workload in that trust domain. Supplying the full SPIFFE ID without a trailing `*` pins the rule to a single workload:

```json
"match": {
  "subject_prefix": "spiffe://prod.example.com/ns/inference/sa/worker",
  "audience": "https://api.anthropic.com"
}
```